**What does the weekly-prep-brief skill in the Common Room plugin actually do?**

It generates a comprehensive weekly briefing that covers all of a rep's external calls in the next 7 days. The skill, named `weekly-prep-brief`, belongs to the Common Room plugin, a partner-built plugin in the anthropics/knowledge-work-plugins repository on GitHub. That plugin connects Claude to Common Room's MCP server and, according to its README, equips Claude with ten skills for common rep workflows, with weekly briefings among them. The briefing deals with external calls, meaning meetings with people from outside the rep's organization.